Consider a proxy whose source code contains a fixed requests-per-minute figure for the Claude API. After Anthropic adjusts the organization's limits, that figure is out of date and the proxy keeps working from it. The remedy is to treat limits as data to be fetched: load them at startup, then refresh them on a schedule so that later adjustments are picked up too. The current values come from the Rate Limits API in the Claude Admin API.